**I'm new to building agents and reading through anthropics/commerce-agents. Am I right that there's a dedicated piece for text the model is supposed to treat as data?**

Yes, that piece exists. In Anthropic's anthropics/commerce-agents repository, the shared `commerce_common` package has a module named `fencing.py`, and it holds `Fence`. The job of `Fence` is to sanitize and fence text that the model reads as data. The same module also handles chip hygiene. Because `commerce_common` contains the mechanisms that both agent roles build on, fencing is part of the foundation under the `shopping_agent` package and the `merchant_agent` package alike.